**Turn 2 in every conversation versus turn 30 in a tenth of them**

Suppose a Claude API integration running Claude Fable 5.2 has two bugs that alter history already sent. One strikes all conversations at turn 2, and the other strikes one conversation in ten at turn 30. The turn-2 bug goes first. Under preserved thinking, each `thinking` block is valid only while the conversation before it matches what produced it, so the earlier the mismatch, the more blocks are dropped. Such a mismatch is a prefix break, and ranking by breadth and earliness reflects the measure called turns of reasoning lost.